Reviewing last week's pages, a database administrator at a university finds one that could have gone either way. He wants to know whether the close call was recognized as close when it was made, and why it ended in waking someone.

The Ambiguity field covers this in Anthropic's On-Call Kit (anthropics/oncall-kit). It is one of five fields in each entry of `paging-log.md`, the log that Claude appends to on every page or no-page decision. The template gives it two forms:

```
- Ambiguity: {{none / "borderline — resolved toward paging per the
  tier-ambiguity rule, because …"}}
```

A clear-cut decision reads "none". A borderline one is marked as borderline, states that it was resolved toward paging under the tier-ambiguity rule, and gives the reason after "because". The administrator can read that reason in the entry and judge the call for himself.